Lucía tested her agency's Claude Code sign-in server on her own laptop at `http://localhost:8080`, and it worked. After she moved it to an internal host, still on plain HTTP, her colleagues' `/login` attempts were rejected.

The server is a Claude apps gateway, the self-hosted service between Claude Code and a model provider. At `/login`, Claude Code accepts a plain `http://` origin only when the gateway host is loopback: `localhost`, `127.0.0.1` or `::1`. Anywhere else, the gateway must be reachable over `https://` from developer laptops and from any browser used for sign-in, because it serves the device-verification page on the same listener.

Lucía has two options. She can provide a TLS certificate through `listen.tls` in `gateway.yaml`, or she can run the gateway behind a TLS-terminating ingress. In both cases she sets `listen.public_url` to the external origin.